**Lookup by Slack ID in the Claude Tag API**

A lookup by Slack ID yields the `slch_` ID that the Claude Tag API uses for reading a channel. In a Slack Enterprise Grid, the lookup should also be tried with the Grid's ID. It can come back with nothing, and the fallback then is to read the workspace with inherited values included. The Claude Tag API is in beta and is available only to Claude Enterprise organizations.